`r.parse()` on a sync client's `.with_raw_response` result is written the same way in versions 0.x and 1.x of the `anthropic` Python SDK. That does not make sync code safe from the upgrade. On the 1.x `APIResponse` class, `r.text` has to be called as `r.text()`, and `r.content` is replaced by `r.read()`; both are breaking changes.

```python
r = client.messages.with_raw_response.create(...)
message = r.parse()   # same as 0.x
body = r.text()       # 0.x: r.text
data = r.read()       # 0.x: r.content
```